Every spreadsheet that staff upload to Claude sails through at a furniture wholesaler, although upload screening is on and failures are set to block. The screening server was written months ago, for prompts only.

The server is the cause. Inference hooks, available to Claude Enterprise organizations, send a file frame to the AI security server for each file that a file check covers. The protocol tells a server to allow any frame type it doesn't recognize, so a server with no file-frame support normally answers `allow`. **Failure handling** governs only an unreachable server or a timed-out verdict, and this server answered, so it lets every file through whatever that setting says.

The order matters: the developer adds file-frame rules to the server first, and only then turns on **Check files** (beta) and confirms.